An energy-saving app lets households upload their electricity bill as a PDF and have Claude explain the charges. In the Go handler, the file arrives as a byte slice named `pdfBytes`. Seeing that the SDK field wants a string, the developer reaches for `string(pdfBytes)`.

A plain conversion leaves the bytes unencoded. In the Anthropic Go SDK, the `Data` field of `anthropic.Base64PDFSourceParam` holds the PDF as a base64 string, a text encoding of binary data, and not the raw file. Go's standard encoder produces it:

```go
b64 := base64.StdEncoding.EncodeToString(pdfBytes)

msg := anthropic.NewUserMessage(
    anthropic.NewDocumentBlock(anthropic.Base64PDFSourceParam{Data: b64}),
    anthropic.NewTextBlock("Explain the charges on this bill"),
)
```

`anthropic.NewDocumentBlock` wraps the source into a document block for the Claude API, with `MediaType` and `Type` set automatically. For a PDF that is available at a web address, the source is `URLPDFSourceParam{URL: "https://..."}` instead.